**I figured the remote Microsoft 365 connector in Claude Desktop on third-party (3P) only involves Microsoft's servers. Why does the setup mention a claude.com address?**

Anthropic hosts the connector service, and the app connects to it. The remote Microsoft 365 connector is an optional feature, and turning it on adds a connection to Anthropic at the host in the connector entry's `url`. In the setup steps, that host is `microsoft365.mcp.claude.com`.

Check the `url` in your own entry to confirm which host your devices reach. If you have counted a device's remaining Anthropic connections on the basis that it uses no optional features, add this host to the list once the connector is in use.